**Q: So the dcf-model skill just picks one growth rate and holds it flat for the whole forecast, correct?**

A: No. The dcf-model skill, in the model-builder plugin of Anthropic's financial-services repository, shapes growth over time in its discounted cash flow projections. Years 1-2 carry higher growth to reflect near-term visibility, years 3-4 moderate gradually toward the industry average, and from year 5 on growth approaches the terminal growth rate. It also models three scenarios instead of a single path. The Bear case is conservative (e.g., 8-12% growth), the Base case is the most likely scenario (e.g., 12-16%), and the Bull case is optimistic (e.g., 16-20%). Those percentage bands are given as examples.